**We've shipped end-customer attribution on the Claude API already. What changes when we extend it to Microsoft Foundry?**

Two conditions apply. First, check how each deployment is hosted: on Foundry, attributing a request with a user profile ID (the `uprof_` value that identifies one end customer) applies only to deployments hosted on Anthropic. Second, link the organization that holds your Foundry resource to the Claude API organization where the profiles were created, and do it before you send an ID. Profile creation stays where it is today, because Foundry has no `/v1/user_profiles` endpoints. New customers are still registered in the Claude API organization, and each request carries the ID in the `anthropic-user-profile-id` header.